# How Claude API Server-Side Fallback Chooses a Speed

When a Claude model declines a request, server-side fallback in the Claude API tries other models for you. Each model in the list is an *entry*, and each try is an *attempt*. Fast mode is the option a request turns on with `speed: "fast"`, and because access to it is per model, every attempt needs its own answer about speed.

The default rule has two conditions. The request must set `speed: "fast"`, and you must have fast mode on the fallback model. When both hold, the attempt runs at fast speed and is billed at fast speed. When either fails, or when that model's fast mode rate limit has been reached, the attempt runs at standard speed.

An entry can override the rule with its own `speed`:

- **Omitted.** The attempt is fast where fast mode is available and has room, and standard otherwise.
- **`"standard"`.** The attempt runs at standard speed.
- **`null`.** The meaning depends on the beta. Under `server-side-fallback-2026-07-01` it selects standard speed. Under `server-side-fallback-2026-06-01` it is treated as though `speed` were omitted.
- **`"fast"`.** The attempt is fast only and never drops to standard. If the model has no fast mode, the whole request fails with a 400 error. If your fast mode limit on the model is 0 or already reached, the previous refusal comes back.

Overrides require entries that you wrote yourself. A request that uses `fallbacks: "default"` has no entry on which `speed` can be set, so controlling the speed of attempts means naming the fallback models.